# Code review: a deploy script for the self-hosted Agent Proxy

A pull request adds this script for running Claude Code's self-hosted Agent Proxy, the proxy that self-hosted runners and their sessions go through, on Kubernetes:

```bash
kubectl -n agent-proxy create secret generic agent-proxy-key --from-literal=agent-proxy-key="$KEY"
kubectl apply -f deployment.yaml
./check-proxy.sh
```

**Line 1: blocking.** `--from-literal` places the key on the command line. Moving the value into a Secret manifest and running `kubectl apply` on it isn't a fix, because by default that command copies the value into an annotation. Neither method is acceptable for the Agent Proxy key or for any other private key. Take this step out of the script and have the operator run the following in their own terminal:

```bash
read -rs KEY && [ -n "$KEY" ] && printf '%s' "$KEY" | kubectl --context '<context>' -n '<namespace>' create secret generic '<secret>' --from-file=agent-proxy-key=/dev/stdin; unset KEY
```

It prompts without echo, passes the key through standard input, and produces a new Secret that holds nothing else.

**Line 3: blocking.** The check starts immediately after the Deployment changes. While the rollout is unfinished, old pods can still answer requests using their previous settings, secrets file, and request hook. `check-proxy.sh` could therefore pass against a pod that doesn't have the change. Wait for the rollout to finish first.

**Line 3, second point.** A success message from the rollout isn't the last condition. Run `kubectl get pods` in the same namespace afterward, and start checking only when no pod is listed as `Terminating`. If this Deployment is scaled to several replicas, the script has to check each pod by name.